For Monday's lab meeting, a staff scientist who wrote his own filtering logic needs figures that show the data before cleanup, where he drew the lines, and what remained. The single-cell-rna-qc skill in Anthropic's Bio-Research plugin supplies three visualization functions in `qc_plotting.py`:

```python
plot_qc_distributions(adata, output_path, title)
plot_filtering_thresholds(adata, outlier_masks, thresholds, output_path)
plot_qc_after_filtering(adata, output_path)
```

`plot_qc_distributions` generates comprehensive quality control plots. `plot_filtering_thresholds` visualizes the filtering thresholds and takes the outlier masks and thresholds as arguments. `plot_qc_after_filtering` generates post-filtering plots. All three take `adata`, the AnnData object, and an `output_path`. One of the skill's examples calls the first function after calculating metrics and before any filtering:

```python
plot_qc_distributions(adata, 'qc_before.png', title='Initial QC')
```